# Five Claude Code Slash Commands Compared, from Minimal to Manual-Only

The frontmatter reference in the plugin-dev plugin's command-development skill gives five complete example commands. They differ in how much YAML frontmatter (optional metadata between `---` lines) they carry.

| Example | Frontmatter fields | Inline bash |
|---|---|---|
| Minimal | none | none |
| Simple | `description` | none |
| Standard | `description`, `allowed-tools` | `` !`git diff --name-only` `` |
| Complex | `description`, `argument-hint`, `allowed-tools`, `model` | `` !`kubectl cluster-info` `` |
| Manual-Only | `description`, `argument-hint`, `disable-model-invocation`, `allowed-tools` | `` !`gh api /deployments/$1` `` |

The minimal command is nothing but a prompt:

```markdown
Review this code for common issues and suggest improvements.
```

The simple command keeps that prompt and places `description: Review code for issues` above it.

Reviewing Git changes is the job of the standard command. It declares `allowed-tools: Bash(git:*), Read` and uses inline bash execution, an exclamation mark followed by a backticked command, to embed the names of changed files in its prompt.

Deployment is handled by the complex command, which the reference labels "All common fields". It sets `argument-hint: [app-name] [environment] [version]`, `allowed-tools: Bash(kubectl:*), Bash(helm:*), Read` and `model: sonnet`. Its body reads the three positional arguments as `$1`, `$2` and `$3`, and it checks cluster status inline.

Approval of a production deployment falls to the manual-only command. Its frontmatter includes `argument-hint: [deployment-id]`, `disable-model-invocation: true` and `allowed-tools: Bash(gh:*)`. An HTML comment states that human judgment is required, the argument `$1` goes straight into the bash call, and the prompt ends by asking the user to type "APPROVED" to confirm.